**Getting Claude Code to export spans**

Exporting OpenTelemetry spans from Claude Code takes two switches and a destination. The first switch turns on telemetry in general, the second turns on the beta tracing feature, and both are required. They are `CLAUDE_CODE_ENABLE_TELEMETRY=1` and `CLAUDE_CODE_ENHANCED_TELEMETRY_BETA=1`, the latter also recognized as `ENABLE_ENHANCED_TELEMETRY_BETA`. The destination comes from `OTEL_TRACES_EXPORTER`. Several exporter types can be listed with commas between them, and `none` turns trace export off.

```bash
export CLAUDE_CODE_ENABLE_TELEMETRY=1
export ENABLE_ENHANCED_TELEMETRY_BETA=1
export OTEL_TRACES_EXPORTER=console,otlp
```